**Counting surviving cache segments by looking at what precedes an edit (Claude)**

To estimate how much cached content outlives an edit, count the segments that come before it. Take a Claude Messages API request arranged as tool definitions, then instructions, then retrieved documents, then chat history. New documents have two segments ahead of them, so two are reused. An altered chat has three ahead of it, so three are reused. The edited segment and all later ones are invalidated. This is how prompt caching works with several `cache_control` breakpoints. On models with preserved thinking, such edits risk a 400 error if thinking blocks are returned, and a new message should carry the change.